The Turn off thinking troubleshooting page on Claude Platform deals with two groups of problems. The first is errors about the Messages API `thinking.type` values `"disabled"` and `"between_tools"`. The second is output quality once thinking is off. On models that allow the setting, such as Claude Haiku 5.5 and Claude Sonnet 5.5, running with no thinking can lead Claude to leave out a tool call that the task requires or to write a tool call as plain text.